A coding-bootcamp instructor reruns a teaching notebook after upgrading the Anthropic Python SDK to v2. Two cells that worked last term now stop with a `TypeError`: one builds a message with `MessageParam(role="user", content="Hello")`, and the other defines a class that inherits from `MessageParam`.

In v1, `anthropic.types.MessageParam` was one `TypedDict`. In v2 it is a union of `UserMessageParam`, `AssistantMessageParam` and `SystemMessageParam`, so calling it or subclassing it raises at runtime, and a type checker flags the call. The same holds for `anthropic.types.beta.BetaMessageParam`. An annotated dict replaces the call, and the type for one role replaces the base class:

```python
message: MessageParam = {"role": "user", "content": "Hello"}

class StudentTurn(UserMessageParam):
    lesson: str
```

Both union names still work in annotations such as `list[MessageParam]`, and plain dict literals need no edits.